**I'm trying to give someone view-only access to Directory management in a Claude Enterprise custom role and can't. Am I missing it?**

You aren't missing anything, because Directory management has no View level. The admin permission is available only at Manage, which lets a member submit and manage directory listings and view observability for listings your organization has published.

That means seeing observability through this permission comes bundled with the ability to submit and manage listings. Directory management is also included when a role has the Libraries permission set to "Can manage," so members who manage Libraries already have it. Like other admin permissions, it applies only to members whose role is set to "Custom."